A print shop operator finds that a free typeface rendered badly on a batch of posters and asks whether its makers guaranteed that it would work. If the font is under the SIL Open Font License 1.1, like those listed in THIRD_PARTY_NOTICES.md in Anthropic's anthropics/skills repository, the license's disclaimer says they did not. The Font Software, meaning the files released under the license, is provided "as is", without warranty of any kind, express or implied. That includes warranties of merchantability, fitness for a particular purpose and noninfringement of copyright, patent, trademark or other right. The disclaimer also says that the Copyright Holder shall in no event be liable for any claim, damages or other liability arising from the use of the Font Software, the inability to use it, or other dealings in it.